The `bedrock` subpackage of `github.com/anthropics/anthropic-sdk-go` connects Anthropic's Go client to Amazon Bedrock (`bedrock-runtime`). Its `WithLoadDefaultConfig` option uses the default AWS credential provider chain, and a `global.` model ID selects the global endpoint.

```go
import (
	"context"

	"github.com/anthropics/anthropic-sdk-go"
	"github.com/anthropics/anthropic-sdk-go/bedrock"
)
// ...
	client := anthropic.NewClient(
		bedrock.WithLoadDefaultConfig(context.Background()),
	)

	message, _ := client.Messages.New(context.Background(), anthropic.MessageNewParams{
		Model:     "global.anthropic.claude-opus-4-6-v1",
		MaxTokens: 256,
		Messages: []anthropic.MessageParam{
			anthropic.NewUserMessage(anthropic.NewTextBlock("Hello, world")),
		},
	})
```

The latest SDK defaults to API version `2026-10-21`, which models numbered 4.6 or lower don't support on Bedrock; requests can return a 400 error. For this model, pin the last major SDK version before that API version.